When the API delivers to an Anthropic telemetry destination, it takes a base URL and adds a per-signal path such as `/v1/traces`, unless the destination has `traces.endpoint_url` set. The base URL points at the destination's OTLP/HTTP endpoint and is reported exactly as it was registered. Terraform exposes it as the `endpoint_url` attribute of each item in `anthropic_beta_telemetry_destinations`, a data source of the Anthropic Terraform provider.